An invoice intake service extracts supplier names and totals with structured outputs, the Claude API feature that holds a reply to a JSON schema. One scanned invoice fails twice in a row with `schema_enforcement_failed`, and the current code silently skips it.

Models later than Claude 5.5 can use that stop reason for output that doesn't match the schema. A second failure calls for comparing the prompt with the schema: both should ask for the same keys and values. A prompt requesting `vendor` while the schema requires `supplier` is the kind of disagreement to fix.

When prompt and schema already agree, the invoice should be logged or routed to a person, never dropped. Further resends might achieve nothing, because the input may be missing a value that the schema requires, or may be a case that the schema has no way to express.